**Name what's permitted or name what's banned: which approach is better for limiting Claude's shell commands?**

Name what's permitted. For the Claude API's bash tool, where your application runs the commands that Claude requests, an allowlist beats a blocklist, since a blocklist passes any command that its author never thought of. Anthropic's Python example accepts nine commands and compares the first token of the command against them:

```python
import shlex

ALLOWED_COMMANDS = {"ls", "cat", "echo", "pwd", "grep", "find", "wc", "head", "tail"}

tokens = shlex.split("grep -c TODO notes.txt")
print(tokens[0] in ALLOWED_COMMANDS)  # True
```

An allowlist check like this one remains a tripwire that catches obvious mistakes, not an enforcement boundary. The session must still run isolated, inside a container or a virtual machine.